**Worked example: an instructor finishes Teaching AI Fluency and shares the result**

Priya teaches first-year writing and has worked through Teaching AI Fluency on Claude Academy. Her department head has asked to see that she completed the course, and Priya has a 20-minute gap between classes. She wants to know whether she can take the final quiz in that gap and what she can send afterward.

*Does the quiz fit?* The course quiz carries a listed duration of 9 minutes, which leaves her 11 minutes to spare if she finishes in the listed time.

*What score does she need?* The final quiz consists of 12 questions, and the pass mark is 80% or higher. Eighty percent of 12 is 9.6. If every question counts equally, nine correct answers come to 75%, which falls short, while ten come to about 83%, which passes.

*What does she skim first?* Priya rereads her notes on how to teach the 4Ds, then on the course's two loops. She checks that she has the pairings right: Delegation goes with Diligence in the Delegation-Diligence loop, and Description goes with Discernment in the Description-Discernment loop.

*What does she send?* After passing, Priya opens her account and views her Teaching AI Fluency completion badge there. She then shares the badge's verifiable link with her department head.